**Small personalized sends versus audience work in Common Room**

For one to ten named contacts who should get personalized messages, the Common Room plugin in anthropics/knowledge-work-plugins uses compose-outreach, which writes drafts before enrolling anyone. Deciding who belongs in an audience, who has to be excluded, and which action fits the signal is the stated worth of another skill, whose runs always close with an outcome for each contact. That skill is contact-actions.